`partial_json` holds the query text when Claude's web search tool is streamed in the Messages API. It appears inside an `input_json_delta`, in a `content_block_delta` event whose `index` matches the `server_tool_use` block:

```sse
event: content_block_delta
data: {"type": "content_block_delta", "index": 1, "delta": {"type": "input_json_delta", "partial_json": "{\"query\":\"latest quantum computing breakthroughs 2025\"}"}}
```

Results come by another route. They are included in the `content_block_start` event of the `web_search_tool_result` block, whose `tool_use_id` refers back to the search call.